Changing a setting in the Long-Horizon Coding Agent Demo (anthropics/riv2025-long-horizon-coding-agent-demo, now archived) does not require editing a file. Variables normally come from the `Makefile` or the environment, but adding `NAME=value` pairs to a make command overrides them, and several can be combined:

```bash
make launch PROJECT_NAME=myapp SESSION_DURATION_HOURS=2.0 DEFAULT_MODEL=us.anthropic.claude-opus-4-6-v1
```

Here `myapp` is a placeholder project name. To check which values are currently in effect, run `make show-config`.